# Questions and answers: repairing worker keys on Kubernetes

These answers apply to self-hosted Claude Managed Agents on Kubernetes after a database restore, with the old release's server running and its sandboxes off. The old release is the one that the backup came from. Environment keys are the keys that workers authenticate with.

**How do I reach the server?** With the server Deployment's name in `$server`, start a port forward and keep it running. Point your client at the server from another terminal and continue there.

```bash
kubectl -n cma-server port-forward --address 127.0.0.1 svc/$server 8400:8400
```

**How do I see which keys the restored database holds?** Change to the old archive's top directory and run `list-keys`. It takes one environment as `-env`, so repeat it for each ID that `ant beta:environments list` prints.

```bash
echo "$ANTHROPIC_API_KEY" | ./cma-server-admin list-keys \
  -base-url http://127.0.0.1:8400 -env env_01595EKxaaTTGwwY3kyXdtbs \
  -key-file - -all
```

**I revoked a key after the backup. What should I do?** The restore made it usable again. Pass its `etok_` ID to `revoke-key` as `-key-id`.

```bash
echo "$ANTHROPIC_API_KEY" | ./cma-server-admin revoke-key \
  -base-url http://127.0.0.1:8400 -env env_01595EKxaaTTGwwY3kyXdtbs \
  -key-id etok_01AbCdEfGhIjKlMnOpQrStUv -key-file -
```

**The key that I created for my own workers is not listed. How do I replace it?** Keys created after the backup are gone. Create another with `mint-key`, which takes the environment ID but no key ID, and give it to those workers.

```bash
echo "$ANTHROPIC_API_KEY" | ./cma-server-admin mint-key \
  -base-url http://127.0.0.1:8400 -env env_01595EKxaaTTGwwY3kyXdtbs -key-file -
```